**Canceling a task at creation with a hook**

To cancel a task as it's created in Claude Code and send Claude the explanatory message, a hook has two options: finish with exit code 2, or print JSON whose top-level `decision` is `"block"`. Setting `continue` to `false` won't accomplish this, because Claude Code disregards that value here. The event the hook needs to run on is `TaskCreated`.